Someone on Mei's team edited a plugin's settings file by hand and wiped out an essential line. Mei, who maintains the plugin, wants her hook to cope with that, and with a file that was never created, without crashing. The plugin-dev toolkit's plugin-settings reference for Claude Code recommends failing gracefully, and treats the two cases differently:

```bash
if [[ ! -f "$FILE" ]]; then
  exit 0  # No error, just not configured
fi

if [[ -z "$CRITICAL_FIELD" ]]; then
  echo "Settings file corrupt" >&2
  rm "$FILE"  # Clean up
  exit 0
fi
```

A missing file is not an error; the plugin is simply not configured, so the hook exits 0. An empty critical field means the file is corrupt, so the hook prints "Settings file corrupt" to stderr, removes the file and also exits 0.